**"Can the vendor just log in and look?"**

An agent that sorts maintenance requests for an apartment manager misbehaves overnight. The on-call developer's boss suggests asking the model vendor to connect to the machine and read the log.

With self-hosted Claude Managed Agents, that isn't possible: Anthropic has no remote access to the server or to its log. The team runs the server, so the team reads the log. The server writes it to standard error, where Docker, Kubernetes or a service manager collects it.

While tracing the fault, the developer should also know which way connections run. The team's applications connect to the server, and so do the workers, the programs that take work from the server and run the agent's shell and file tools in sandboxes. The server never opens a connection to a worker.